An accountant-turned-developer plans to expose invoice lookups from a private machine to Claude. Her real tools are unfinished, and she wants a throwaway target to prove the connection works first.

The Docker Compose quickstart for MCP tunnels on Claude Platform (research preview), which connect Claude to private MCP servers, supplies one. An MCP server offers tools Claude can call, and this Python sample, saved as `hello_server.py`, offers a single greeting:

```python
from mcp.server import MCPServer

mcp = MCPServer("hello-server")


@mcp.tool()
def hello(name: str = "world") -> str:
    """Say hello to someone."""
    return f"Hello, {name}!"


if __name__ == "__main__":
    mcp.run(transport="streamable-http", host="0.0.0.0", port=9000, stateless_http=True)
```

The `@mcp.tool()` decorator defines `hello` as a tool. The server uses the `streamable-http` transport with `stateless_http=True` and listens on `0.0.0.0`, port 9000, the port the quickstart's proxy route points to.